**Worked example: replaying an expired message thread in Python**

A support agent built on `claude-opus-5-6` uses message threads, a Claude Messages API beta in which the server stores a conversation for a short time. The code sets `thread` by hand through `client.beta.messages.create`.

The customer writes "Hi! I have a question about an order." That first turn goes out as a create request, and the agent saves the exchange in its `history` list and the response id in `previous_id`.

The customer then goes quiet for ten minutes. A thread expires 5 minutes after its last request, so when "How long does standard shipping take?" goes out as a continue request, the SDK raises `anthropic.APIStatusError` for a 404. The agent looks up `error.details.error_code`, tolerating absent keys:

```python
body = e.body if isinstance(e.body, dict) else {}
code = ((body.get("error") or {}).get("details") or {}).get("error_code")
```

The code is `thread_not_found`, and the previous reply was not from a replay, so the agent rebuilds the thread. The API offers no way to read a thread, which makes the locally kept `history` the material for the new request:

```python
reply = client.beta.messages.create(
    model="claude-opus-5-6", max_tokens=16000, cache_control={"type": "ephemeral"},
    system=SYSTEM,
    messages=history + new_messages,
    thread={"type": "create"},
    betas=["message-threads-2026-08-12"],
)
```

This call has exactly the form of the first turn: the system prompt `SYSTEM` is back, and `messages` joins the earlier conversation to the shipping question. The new `reply.id` replaces `previous_id`.

The agent would have replayed in the same way for `thread_already_continued` or `thread_continue_in_flight`. A `thread_unsupported_request` code would have ended threading for this conversation, and any code outside these four would have been re-raised.